**Q: Smoke test to confirm browser use is wired up on the Claude API?**

Send a Messages API request that has two things: a `browser_toolset_20260801` entry in `tools`, with no `name`, and a user prompt whose task involves webpages. Other tools can stay in the same array. With the Python SDK:

```python
client = anthropic.Anthropic()

response = client.messages.create(
    model="claude-opus-5-6",
    max_tokens=2048,
    tools=[{"type": "browser_toolset_20260801"}],
    messages=[
        {
            "role": "user",
            "content": "Open example.com/docs and find the pricing link.",
        }
    ],
)
print(response)
```

Check the response for `stop_reason: "tool_use"` and at least one `tool_use` block. Each block is a call to a member tool, meaning one browser operation such as `navigate`, and it's tagged `"toolset_name": "browser"`. Your application then has to run those calls against its own browser and return the results.